For managing processes, the agent may use `ps`, `lsof`, `sleep` and `pkill`, the last of these for dev processes only. To inspect files it has `ls`, `cat`, `head`, `tail`, `wc` and `grep`; for Node.js work it has `npm` and `node`; and `git` handles version control. Nothing beyond these commands is permitted by the bash allowlist in the Autonomous Coding Agent Demo, part of Anthropic's claude-quickstarts repository.